**Q: Are "Bundle Domains", "network rules" and "domain entries" three separate things I have to manage in Claude Tag?**

No, all three names point to a domain entry, which is an entry in a Bundle that allows or blocks requests to hosts. The error messages of the Claude Tag API (beta, Claude Enterprise organizations only) use different words for it. "Bundle Domain" appears in messages such as this one for `domain_read_only`:

```text
the Bundle Domain is read-only
```

"Network rule" appears in `credential_host_restricted` messages, where it means a domain entry that blocks a host. For a credential request, that entry can sit in any Bundle, even one attached somewhere else, and entries that require approval also appear as block entries when you read a Bundle's domain entries.